**Recognizing a stuck session in one thread**

A support engineer named Hana asked Claude a question in a Slack thread. A working indicator appeared under her message, but no reply or error followed. Colleagues are getting answers from Claude in other channels and threads. She considers asking for the app to be reinstalled.

In Claude Tag, the Claude app in Slack, she should first check the thread for two notices:

* one beginning `:mute: Claude is muted in this thread`
* one ending `stopped Claude's response in this thread. Mention @Claude to pick up again.`

With neither present, that thread's session is stuck, and workspace-level fixes such as reinstalling don't apply. `@Claude !restart` starts a fresh session, but it's a last resort: it abandons work in progress, and a silent session may still be busy with a long task.